The `integrate_cross_system` function in the scvi-tools skill's sysVI reference (bio-research plugin, `anthropics/knowledge-work-plugins`) trains `scvi.model.SCVI`, not a SysVI class. The system enters as a categorical covariate. The within-system `batch_key` is used only if that column exists in `adata.obs`, and `None` is passed otherwise. The model has two layers and trains for at most 300 epochs with early stopping.

```python
scvi.model.SCVI.setup_anndata(
    adata,
    layer="counts",
    batch_key=batch_key if batch_key in adata.obs else None,
    categorical_covariate_keys=[system_key]
)

model = scvi.model.SCVI(adata, n_latent=n_latent, n_layers=2)
model.train(max_epochs=300, early_stopping=True)
```